**Q: One of my subagents is sitting on a tool call I never answered. If I interrupt that thread, what happens to the call, and does the model get a turn to react?**

The model is not sampled. In a Claude Managed Agents multiagent session (beta), a child thread waiting on your client is blocked on `requires_action`. A `user.interrupt` against it closes each pending tool call with an error tool result that reads `"Tool execution was interrupted before completion. Please retry."` The server then directly re-emits `session.thread_status_idle` with `stop_reason: end_turn`. This covers ordinary child threads. A thread belonging to a dynamic workflow run follows the separate rules for interrupting while runs are open.